The release notes writer and the internal help desk are two project ideas for the Freeform breakout, the build-your-own exercise in Anthropic's agent-sdk-workshop. The release notes writer uses the `code` tools to read changelogs and hands polish to the `writer` sub-agent. The internal help desk is a lighter version of customer-support, with employee questions as its subject.